**`max_items` in `anthropic_beta_deployments`**

`max_items` is an optional Number argument of `anthropic_beta_deployments`, the Anthropic Terraform provider's data source for listing Claude Managed Agents deployments. It sets the maximum number of items to fetch into the read-only `items` list. When the argument is unset, or when it is set to 0, the data source fetches all items.

```hcl
data "anthropic_beta_deployments" "first_ten" {
  max_items = 10
}
```